A build engineer named Tomas has written a custom subagent in Claude Code that upgrades dependencies. A subagent is a specialized assistant that handles a delegated task in its own context window and returns a summary. Tomas wants this helper to edit its own copy of the files, and on some days he wants the same separation for the session he starts himself.

Worktree isolation covers both needs. It runs Claude in a separate git worktree under `.claude/worktrees/`, and there are two ways to enable it. The first is the `-w` command-line flag:

```bash
claude -w
```

The second is a line in the subagent's config:

```yaml
isolation: worktree
```

Tomas adds the config line to his dependency subagent and uses the flag when he launches Claude Code for an experiment.